**`policy_category` in `BetaComplianceReviewVerdictParam`**

`policy_category` is a field of `BetaComplianceReviewVerdictParam`, the caller's conclusion on one message of a review case in the Claude platform's beta Compliance API. It names the policy category that the message violated, chosen from the values that the request's `policy_categories` accepts. The field is optional when `determination` is `violation`, and it should be left out when `determination` is `no_violation`. The `item_id` below is a placeholder.

```json
{
  "determination": "violation",
  "item_id": "<item_id of a transcript>",
  "policy_category": "cyber"
}
```